**Dropping a broken piece from a pane**

Omar builds a dashboard pane for his game studio's tools team as a Claude Code mod, a plugin that draws interface through a `ui.render` hook. One part of the pane is a `Client`, and when it fails he wants the rest of the pane to be drawn without it. He was about to add his own polling to detect the failure and repaint.

The `ui.fault` event covers this. When a `Client` in a render site (a place the mod draws, such as a pane) fails and the mod handles `ui.fault`, Claude Code waits for the `ui.fault` hooks to return and then runs `ui.render` one more time.

Omar can set a flag in his `ui.fault` hook and check it in `ui.render`, leaving the `Client` out of what he returns. That extra run depends on the mod handling `ui.fault`.